**The arithmetic of jitter in scheduled deployments**

Jitter is a variation in start time that Claude Managed Agents applies to scheduled deployments (beta) to distribute load. A scheduled deployment starts agent sessions according to its `schedule`, which pairs a cron `expression` with a `timezone` and resolves to one minute at the finest. The jitter rule has three numbers: up to 15 percent of the interval between runs, a minimum of 5 seconds and a maximum of 9 minutes.

| Interval between runs | 15 percent of it | Upper bound on jitter |
|---|---|---|
| 10 minutes | 90 seconds | 90 seconds |
| 30 minutes | 4.5 minutes | 4.5 minutes |
| 1 hour | 9 minutes | 9 minutes |
| 1 week | about 25 hours | 9 minutes |

The ceiling takes over once runs are an hour or more apart.

None of this variation appears in `schedule.upcoming_runs_at`, the list of fire times returned when a deployment is created. Those timestamps follow the configured schedule exactly. For `"0 20 * * 5"` in `America/New_York`, the example response for deployment `depl_01xyz` lists `"2026-05-09T00:00:00Z"`, `"2026-05-16T00:00:00Z"` and `"2026-05-23T00:00:00Z"`. The entries are seven days apart, so each run falls under the last row of the table. That object is `"active"`, with `paused_reason` and `last_run_at` both `null`.

Use the list to verify that the expression and timezone mean what you intended, and use the jitter bound to judge how far a real start can differ from it.

A separate number limits how many schedules can exist: each organization may have 1,000 scheduled deployments, and Anthropic support is the contact for more.